SEP-1046, the Model Context Protocol (MCP) proposal created on 2025-07-23, is fully backward compatible. It introduced the OAuth client credentials flow as a new authorization flow for machine-to-machine scenarios, where no end user is available for interactive authorization, and it did not alter the MCP authorization flows that already existed. The proposal has Final status and reflects the design as accepted, so the current MCP specification and its changelog should be used for authoritative requirements.